**A Safety Notice with `kind.type` `question` arrived. Do we reply by responding to the Safety Case?**

No, answer a `question` by contacting your Anthropic account team. Responding to the Safety Case is how you answer a different kind, `response_requested`, which is a request to respond. The third kind, `warning`, is a warning.

For background, a Safety Notice is a message from Anthropic. It can concern one Safety Case, several of them, or your organization as a whole, so it won't always map to a single case. It can also ask for an answer by a set time. You read Safety Notices through Claude Platform's Safety Cases API (beta, part of the Compliance API), and Anthropic can add other kinds, so accept ones you don't recognize.